The Rate limits page in the Claude Console shows an organization's Claude API rate limits, meaning its maximum requests per minute (RPM) and tokens per minute (TPM). Its address is `https://platform.claude.com/spending/rate-limits`. Spend limits, which cap monthly cost, are viewed on a different Console page, at `https://platform.claude.com/spending/spend-limits`.